Every morning Farah, a backend lead, pastes the same block of text into Claude Code: how her team names things, how commit messages should read, what a review must check. When she forgets, the output drifts from the team's conventions. She keeps the block in a notes file and is tired of repeating it.

Skills are the Claude Code feature for this, since they let her teach Claude Code her standards once so that it applies them consistently. Claude Academy explains how in the course "Introduction to agent skills", which has 6 lessons and takes 1 hour. Farah can find it by name on the "All resources" page at academy.claude.com/all. After the course, the conventions in her notes file are the material to turn into skills, rather than text to paste into each session.